# Questions and answers: what the Claude Messages API reports about a request

**Why did the prompt cache not reuse the whole prefix of an earlier request?**
The `Diagnostics` object answers this. It is a request-level object that reports why the prompt cache could not fully reuse the prefix of a particular request, the one named by `diagnostics.previous_message_id`.

**How does the API learn which earlier request to compare against?**
Through `DiagnosticsParam`, also a request-level diagnostics object. It currently carries the previous response id, which is used for prompt-cache divergence reporting.

**Which object describes the container behind the code execution tool?**
`Container`. It holds information about the container used in the request.

**How is a skill that was loaded in a container represented?**
By `ContainerSkill`, which is a response model for exactly that case.

**An image was too large. Where is the allowed size stated?**
In `ImageDimensionsTooLargeErrorDetails`, whose `error_code` is `"image_dimensions_too_large"`. Its numeric field `max_side_length_pixels` gives the limit that the images exceeded.

**Does that limit apply to width or to height?**
To either. The value is the largest width or height, measured in pixels, that an image on that request may have.

**What separates `Diagnostics` from the error details object?**
They report on different things. `Diagnostics` concerns prompt-cache reuse relative to a previous request, while `ImageDimensionsTooLargeErrorDetails` concerns images that went over a pixel limit on the request.